`*.` wildcards and shared-hosting domains where anyone can publish content are the entries to avoid in `allowed_hosts`, the host list of a `limited` Claude Managed Agents (beta) environment. List only hosts that you operate or trust. The sandbox can use any credential that a command supplies when it contacts an allowed host, including a credential that someone hid in text the agent reads.